**Q: My understanding is that anyone can add the Clio plugin to Claude and get every feature in every jurisdiction. Is that right?**

No, two conditions apply. The Clio plugin for Claude requires Clio Work, so adding it from the Claude marketplace is not enough by itself. The features and jurisdictions a user gets also depend on that user's plan. The plugin's listing describes legal research, docket analysis, drafting, document review, citation checking and work with firm records in Clio Manage, but the plan determines which of those features are available. The same holds for the jurisdictions covered.